**My custom tool in Claude Managed Agents just passes back the full record from our backend. More data can only help the agent, can't it?**

It can hurt. A bloated response uses up context and makes the relevant details harder for the agent to pick out. In Managed Agents (beta), your code builds the result that a custom tool returns to the session, so trim it to high-signal information. Keep only the fields needed to decide the next step and drop the rest. For identifiers, send semantic, stable ones such as slugs or UUIDs in place of opaque internal references.